**Reading a marketplace listing: the Sentry CLI plugin, field by field**

A listing in the Claude plugin marketplace carries several fields, and each answers a different question. The Sentry CLI plugin makes a compact example.

*What is the plugin for?* The summary under the title says that the plugin offers skills for interacting with Sentry from the command line through the Sentry CLI.

*What is known about the developer?* The field called "Developer tier" reads "Verified." The listing defines the term this way: "Verified plugins come from developers whose identity Anthropic has verified." The definition is a statement about who the developer is, and Anthropic is the party that did the verifying.

*What comes with it?* One item appears under "What's included." It is a skill called `sentry-cli`, described as a "Guide for using the Sentry CLI to interact with Sentry from the command line."

*Which names are easy to confuse?* Three similar names appear together. "Sentry CLI" is the title of the plugin. "The Sentry CLI" is also the command-line tool that the plugin's skill teaches how to use. The lowercase, hyphenated `sentry-cli` is the name of the one skill inside the plugin.